**The session `metadata` field as a carrier for file references**

The `metadata` field of a Claude Managed Agents session (beta) is where you pass file references for a self-hosted sandbox. The C# and Go SDKs spell it `Metadata`. A reference identifies the content that the session needs, with an S3 path and a commit SHA as typical examples. Because Anthropic mounts no files into self-hosted sandboxes, your launch code reads these references and stages the files itself.